**Q: What type comes back from Get Work Item?**

A `BetaSelfHostedWork` object. That is the return type of the Claude API's beta endpoint `GET /v1/environments/{environment_id}/work/{work_id}`. The object is the work resource, and it represents a unit of work in a self-hosted environment. Each call describes the one item named by `work_id` within the environment named by `environment_id`.

For context on what the object stands for, work items are queued when sessions are created or when long-dormant sessions receive new messages. The environment worker polls for them and executes the work in a self-hosted sandbox. In the example 200 response, the object's `type` field is `"work"`.